A developer holding a parent organization key might narrow a Compliance API Activity Feed request to one linked organization, hoping to see the sign-ins copied to it. No copies come back, because parent organization keys never receive the copies that the feed records for linked organizations. What the key can read are the originals of those sign-ins, sign-outs, and setting changes. To get them from `GET /v1/compliance/activities`, send the request without the `organization_ids[]` filter.